`top_p` can be written in Python as a keyword argument, `top_p=`, or as a quoted dict key, `"top_p"`. It is one of the sampling parameters, with `temperature` and `top_k`, removed in `anthropic` Python SDK 1.x, and an upgrade search from 0.x has to find both spellings. Searching for the bare name does that:

```bash
rg -n -F "top_p" src/
```

Some results will be unrelated to the SDK. A `temperature` variable for a thermostat is an example, and it stays untouched.